Importing an agent that connects to MCP servers leaves you with configuration that has no server addresses in it. URLs count as sensitive in the Anthropic Terraform provider, so Terraform writes `null` in their place when it generates resource blocks for an import. Restore them before applying. For agents, they go under `mcp_servers`. For vault credentials, the two arguments to fill are `mcp_server_url` and `token_endpoint`.